**What happens to a mod's calls after Esc or Stop**

Once a user halts a running Claude Code turn, for example by pressing Esc or choosing **Stop**, a mod can't start new work in that session until the user sends input again, for instance by typing a message at the prompt. Calls that try are refused. This post-interruption handling needs Claude Code v2.1.304 or later, except in the case of `$.prompt.submit` and `$.command.run`. A mod recognizes the situation by the reason text in the result or error: `the session was stopped and nobody has sent input since`.